A market-news digest asks Claude questions that involve web search, and some calls feel slow. The developer's stopwatch code around the HTTP call reports a single duration, which can't show whether the time went to the model or to the search.

OpenTelemetry tracing on the Claude API breaks that call apart. For a Messages API request that creates a message, the API emits a server span named `anthropic.messages.create`; a span is one step in a trace. Beneath it, the API adds an `anthropic.model_request` span for every model request, plus a tool span each time it runs a server tool or an MCP connector tool.

A request with one search between two model requests looks like this:

```text
anthropic.messages.create (SERVER)
  anthropic.model_request
  anthropic.tool_use web_search
  anthropic.model_request
```

With API tracing set up, the timing on each child shows where the delay sits.